Consider two prompts that an application sends repeatedly to Claude Opus 5.5, one of 300 tokens and one of 900 tokens. Only the longer one is eligible for prompt caching, the Claude Platform feature under which cached tokens are read at $0.20 per million on this model. The 300-token prompt falls short of the cutoff, which is called the minimum cacheable prompt length and stands at 512 tokens for Claude Opus 5.5.